**Q: Our API route sits in the same folder as our token endpoint, and Claude Tag refuses it with the "lists allowed API paths" 403. Any way around that?**

There are two ways, and they apply both when the path is in the token endpoint's folder and when it contains something that can't be listed in **Allowed API paths**. The first is to have Claude use another path. The second is to put the API on a different host and connect the authorization server again in Claude Tag's federated agent access, this time with **Allowed API hosts** that don't cover the token endpoint's host. Check wildcards when you do, since `*.example.com` would cover a token endpoint on `auth.example.com`.